**Q: I trim old thinking blocks with context editing to keep things lean. Any interaction with the advisor tool?**

There is one, and it affects cost. When `clear_thinking` uses a `keep` value other than `"all"`, the transcript quoted to the advisor model shifts every turn. Advisor-side caching, enabled by `caching` on the advisor tool definition (beta, Claude API), relies on a stable prompt prefix from one advisor call to the next, so the shifting transcript produces cache misses.

The quality of the advice is unaffected. You simply pay more than you would with cache hits. Set `keep: "all"` to keep the advisor's cache stable.